**Can headers alone cause a 400 from the Plugins API? My request has no body and no query string.**

Yes. Check first whether you send the `ce-plugins-2026-09-01` beta. In the Claude Enterprise Plugins API, a request that does not send that beta returns `400` if its `anthropic-version` header is missing or invalid.

A request without `ce-plugins-2026-09-01` also returns `400` in three other cases: it sends a beta that the API does not recognize, it sends a beta that your organization does not have access to, or it sends two betas that conflict. When debugging, look for a typo in the beta name, inspect any other betas your client attaches, and verify the `anthropic-version` value.